A revenue analyst has a list of deals that shows only an ID for each customer, and his manager wants the company names beside them. In SOQL, the Salesforce query language, a parent relationship is followed with a dot path, up to 5 levels deep, as the salesforce plugin's API reference in Anthropic's claude-tag-plugins repository explains. How the path begins depends on the kind of lookup field. A standard lookup drops its `Id` suffix, so `AccountId` leads to `Account.Name`. A custom lookup replaces `__c` with `__r`, so `Parent__c` leads to `Parent__r.Name`. Since opportunities have an `AccountId` field, he can get the names in the same query:

```
SELECT Id, Account.Name FROM Opportunity
```